# Questions and answers: sub-agents in the Agent SDK workshop

These questions come up when working with sub-agents in Anthropic's Agent SDK workshop, which uses the Python Claude Agent SDK. A sub-agent is a secondary agent that takes on work delegated by the main agent.

**Why did Stage 2 get slower?**
Spawning a sub-agent costs a separate round-trip to the API. With two of them, an additional 5–10 seconds is easily reached, and that delay is expected.

**The very first request was slow even without sub-agents. Is something wrong?**
Probably not. The initial API request needs a few seconds to warm up, and subsequent ones are faster. To exclude a network issue, try a plain request from the shell:

```bash
curl https://api.anthropic.com/
```

**My sub-agents are enabled. Why does the main agent never use them?**
The model needs an instruction to delegate. Normally the workshop's shared runner supplies one by adding a "you can delegate to these sub-agents" suffix to the system prompt, the text that sets the agent's standing instructions.

**How could that suffix go missing?**
It might disappear if you overrode the way the system prompt is assembled. Look at the prompt that your version produces and see whether the delegation text is still present.

**Delegation works and nothing errors, but the answers are weak. What should I change?**
Make the system prompt more specific. Compare these two versions:

- Too vague: "Be helpful"
- Actionable: "When given a ticket, first look up the customer, then search the KB, then draft a response"

The second version tells the agent which steps to take on a ticket and in what order.